**Reference: money connectors read by business-pulse**

Step 1 of the business-pulse skill, in Anthropic's small-business plugin (GitHub repository anthropics/knowledge-work-plugins), gathers data through connectors, the integrations to a business's tools. The skill tells Claude to send all connector calls in a single parallel batch, following the tool-to-metric mapping in `reference/data_sources.md`. Serial pulls are ruled out because latency "turns a 30-second skill into a painful wait."

The table lists the financial connectors in that batch. P&L stands for profit and loss.

| Group | Tool | What the skill reads |
|---|---|---|
| Ledger | QuickBooks | Cash balance, month-to-date revenue, outstanding receivables, overdue invoices |
| Ledger | Xero | Cash position, receivables, P&L trend |
| Ledger | Zoho Books | Bank balances, invoiced revenue, overdue invoices |
| Payments | PayPal / Square | 7-day settlements, sales trend, failed or pending transactions |
| Payments | Stripe (if connected) | Settlements, sales trend, failed payments, new disputes |
| Commerce | Shopify (if connected) | Orders, revenue, sales trend, fulfillment issues |
| Commerce | Square (if connected) | Fulfillment issues |
| Spending | Ramp (if connected) | The week's company card spend and the account balance, read-only |
| Spending | Gusto (if connected) | Next payroll run date and amount |
| Spending | Expensify (if connected) | Last week's card spend and expenses missing receipts, read-only |
| Spending | TikTok Ads (if connected) | Last week's ad spend, results and cost per result |

Three rows carry special handling. Zoho Books has no P&L endpoint, so the revenue line shows invoiced revenue and states that it does. A fresh Stripe dispute goes straight to the watch list of urgent items. TikTok Ads figures are included so that paid spend appears beside the sales it claims to drive.